Data scientists, engineers, consultants and back office team members made up a group of six hundred employees at Quantium, an AI and data analytics firm based in Australia, who shared one tool beyond the company-wide Claude Enterprise deployment. That tool was Claude Code. Quantium executive Justin Spratt gave the number to Anthropic when describing the firm's internal Claude footprint, which reached all 1,200 employees through Claude Enterprise.